Hana is about to list her hobby Model Context Protocol (MCP) server in the central catalog. Her draft description mentions her hometown, and she assumes that she could later ask other sites to delete it.

The Privacy and Publicity clause for the official MCP Registry (currently in preview) says that any server metadata she publishes may be made public, including personal data such as her GitHub username, domain name or details from the server description. Others may process that information. For example, subregistries might add her repository's GitHub star count or run automated security scans on her code.

By publishing, Hana agrees to such processing and waives rights that some jurisdictions give to access, rectify, erase, restrict or object to it. She should remove the hometown before publishing if she wants it kept out.